Kathie Lui, Product Manager for Central AI at HubSpot, identified connector sprawl as her specific pain point while Claude Cowork rolled out across the company. She was managing requests to add new tool integrations through ServiceNow requests and Asana tickets, fielding questions in Slack, tracking approvals in Google Sheets and coordinating with the security review team, all at once. Lui said Cowork "was the first tool that could sit on top of all the others."